Kenji, a mobile developer, traced an export bug with Claude in his personal Slack channel. The fix concerns a whole team, and inviting all of them into his channel makes little sense when they already work in #export-team.

Claude Tag's `!fork` command carries the work into that channel. In his thread, he names the target channel and gives an instruction:

```text
@Claude !fork #export-team summarize the export-flow bug for the team: what's been tried, what's decided, and what's still open.
```

Claude starts a new thread in #export-team with Kenji's thread as background, and leaves a link in his channel so he can follow along.

Conditions apply on both ends. The target must be a public channel that both Kenji and Claude are in, and his own channel must be public for the fork to run.